**Is `VertexClient` right for the Anthropic managed Google Cloud offering?**

*We're adopting Claude Models on Google Cloud (Anthropic managed). I assumed anything on Google Cloud goes through `Anthropic::VertexClient` in Ruby. Correct?*

No. `Anthropic::VertexClient` is for the Google managed offering. For Claude Models on Google Cloud (Anthropic managed), the Anthropic Ruby SDK provides `Anthropic::GoogleCloudClient`, which is in beta. It ships in the main `anthropic` gem and needs the `googleauth` gem installed as well.

To give the client your workspace ID, either pass `workspace_id:` when you construct it or set the `ANTHROPIC_GOOGLE_CLOUD_WORKSPACE_ID` environment variable. The constructor form looks like this:

```ruby
anthropic = Anthropic::GoogleCloudClient.new(workspace_id: "your-workspace-id")
```